**Our security server rejects big request bodies with a 413. After some people uploaded large files, Inference hooks stopped calling it entirely. Are these related?**

Very likely. Inference hooks (Claude Enterprise) treats an HTTP `413` from your AI security server as a failure. When **Send file content** is on for file checks (beta) and the server refuses large bodies, repeated large uploads can trip the circuit breaker, which stops all calls to your server. From that point both prompts and files either fail or go uninspected, according to your **Failure handling** setting.

The preferred fix is to make the server accept the full request size. Where that isn't possible, reduce **Largest file size (MB)** so that file frames remain below the size your server accepts.